**Q: My Claude API agent makes several calls per job. How do I turn that into one dollar figure per task?**

Compute a cost from the `usage` on every response, sum those costs across all turns of a task, then divide the total for the eval set by the number of tasks. The Claude Cookbook guide "Cost Optimization on the Claude API" (August 9, 2026) does this in Python, where `usage_cost` is the notebook's own pricing helper and `EVAL_CLAIMS` is its task list:

```python
# after each turn's response r
cost += usage_cost(r.usage, model)

# after each task
total += cost

# after the whole eval set
per_task = total / len(EVAL_CLAIMS)
```

Track turn counts and correct answers alongside cost, so a cheaper run that misses tasks is visible.